# How to Request an Alts Brief in Claude for Financial Advisors

These steps are for an advisor using the alts-brief skill in Anthropic's Claude for Financial Advisors plugin, which builds a pre-meeting brief on a client's alternative investments ("alts").

1. **Phrase the request.** Type "/alts-brief", or say something like "alts brief", "how's [client] doing on their alts", "prep the [client]'s alts review" or "what's going on with [client]'s PE/private investments". Any request to review a household's alternative positions before a meeting works too.

2. **Name the client or household.** This is the only required input.

3. **Name the exact entity you mean.** Alts are frequently held below the household level, in an IRA, a trust, a single person's name or one account. The skill calls this level the "identity grain" and tells Claude to take it literally. "The Whitmore Trust" means that trust. A named account is not silently widened to its household, and a household is not cut down to one account.

4. **Add a cutoff date if you want one.** An as-of date anchors the "recent activity" portion of the brief. Without one, that portion covers the time since the last brief, or the trailing 12 months when no earlier brief exists.

5. **Add a fund or manager if you want only part of the book.** This input is optional as well.

6. **Expect work to start without a go-ahead question.** With the client and grain known, the skill has Claude narrate what it is doing and proceed instead of asking "should I start?". Approval is sought at two other points: the format conversion at the end and the /compliance recommendation.